The implementation guidance in the Zoom plugin's Meeting SDK Electron architecture guide gives three recommendations for apps built on the Zoom Meeting SDK's Electron wrapper. Callback routing should be centralized in one internal event bus. Each module should have typed wrapper methods, which are meant to reduce invocation mistakes. SDK return codes should be logged consistently for diagnostics. The plugin is partner-built and is kept in Anthropic's knowledge-work-plugins GitHub repository.